Priya runs a support bot for a bicycle shop. A customer who chatted with it yesterday comes back today, and her workaround is to paste the old conversation into the new prompt. The TypeScript Agent SDK has three string options in `query()` that handle this directly.

The `resume` option takes the ID of the session to pick up again. The `resumeSessionAt` option resumes the session at a specific message, identified by its UUID. The `sessionId` option makes a session use a UUID that she chooses, in place of the auto-generated one, so she can store that ID with the ticket in advance.

```typescript
import { query } from "@anthropic-ai/claude-agent-sdk";

// Day one: choose the ID
query({ prompt: "My brakes squeak", options: { sessionId: ticketUuid } });

// Day two: continue
query({ prompt: "Still squeaking", options: { resume: ticketUuid } });
```